**Checking whether a workflow plan can define unsaved agents (Anthropic Terraform provider)**

To find out whether the plan of a workflow run is allowed to define agents that are not saved, called inline agents, read the agent's multiagent configuration through Terraform. The Anthropic Terraform provider, a public beta installed from `anthropics/anthropic`, returns this in its `anthropic_beta_agents` data source as a pair of nested attributes named `enabled` and `disabled`, neither with any fields of its own. Both sit under the read-only `inline_agents` attribute of the enabled workflows block:

```text
items.multiagent.multiagent_20261001.workflows.enabled.inline_agents.enabled
items.multiagent.multiagent_20261001.workflows.enabled.inline_agents.disabled
```